Two features are on the roadmap for a property management app built in Go. One lets Claude answer tenant questions by looking up office hours. The other lets Claude book a plumber, but only after the building manager says yes. The team wonders whether both should use the same loop.

In the Claude API's Go SDK, the tool runner (`BetaToolRunner`, beta) handles the tool use loop automatically and is recommended over writing the loop yourself, so the office hours feature belongs there. A manual loop, in which your code executes tools and returns the results, fits three cases: a tool call needs a person's approval first, you want custom logging, or execution is conditional. The plumber booking is the first case. If that feature were already built on the tool runner, approval could be gated in the tool's handler.